**`product` in Get Plugin Usage rows**

`product` is an optional field on rows from the Claude API's Get Plugin Usage endpoint (`/v1/organizations/analytics/plugins`), naming the product that produced the row's activity. It is present only when the request grouped by `product` through `group_by[]`. On this endpoint just three values occur: `cowork`, `claude_code` and `chat_cowork_unified` (Chat and Cowork unified, which is Cowork's features inside claude.ai chat). The list is limited to these because they are the only surfaces with plugin attribution.